The Claude API's beta Delete Bundle Credential endpoint for Claude Tag takes two path parameters, both strings. `bundle_id` is the identifier of the Bundle and begins with `capp_`. `credential_id` is the identifier of the credential and begins with `apc_`. They fill the two placeholders in this path:

```
DELETE /v1/organizations/claude_tag/bundles/{bundle_id}/credentials/{credential_id}
```